**A plugin version shaped like `<manifest version>-<hash>`**

When a Claude Code plugin's version consists of its manifest version followed by a hyphen and a hash, or of a bare 12-character hash when the manifest has no version, the hash may come from a command's output. Setting `version` in the marketplace entry changes nothing for such a plugin, because Claude Code disregards that field here. This is the rule for the `command` source type, the one type that always bases its version on what the command produced.